**Does the Claude API have somewhere to put files?**

*I was under the impression that Claude's API has no upload feature at all. We ask many separate questions about one product manual, so that would be annoying.*

It has one: the Files API. Its purpose is uploading and managing files for use across multiple Claude API calls, which matches a manual that many questions depend on. The endpoints are `POST /v1/files` and `GET /v1/files`, both under the base URL `https://api.anthropic.com`. The Files API is not one of the beta APIs; those are Agents, Sessions and Environments. Direct HTTP calls that go on to ask Claude your questions still need the usual credential header, plus `anthropic-version` and `content-type`.